**Locating a mod event, method, or prop by what you want to know**

To see the fields of a Claude Code mod event, search the type declarations (`claude-code.d.ts`) for its quoted name, such as `'tool.call'`, then look up the type that entry points to. A method such as `$.fs.write` is listed under its namespace, found by typing `fs: {`. For what a hook's `next` argument looks like, the search text is `type Next<`. The props of a render site sit under the site's name and a colon, as in `AbovePrompt:`, while an element's props use the suffix `Props`, as in `ButtonProps`.